The data-explorer template in the Playground plugin for Claude Code defines a two-column page layout for data-focused playgrounds, which are single HTML files for configuring something visually. The left side holds the controls panel. The right side is split in two: formatted output sits on top, shown either as syntax-highlighted code or as a visual diagram, and the prompt output area sits beneath it with a button labeled "Copy Prompt".